Rather than working through each setup step alone, a developer can hand the job to Claude Code by typing the following:

```text
/claude-api help me configure a customer-managed encryption key with AWS KMS
```

The feature being configured lets an AWS KMS key that the organization owns be used in Claude Platform or Claude Enterprise, once Anthropic has been granted access to that key. Its name is customer-managed encryption keys, or CMEK.